**Q: I assumed that a service account's role change in a workspace would show up in the activity feed as a removal followed by an add. Do I need to pair those up to work out the old and new role?**

Role changes have their own activity type in the Claude Compliance API. `GET /v1/compliance/activities` returns `platform_service_account_workspace_member_updated` when a service account's workspace membership role was updated.

The before and after values are in the `updates` array. Each object in it has three fields:

- `type`: the membership field that changed, either `"workspace_role"` or `"unspecified"`.
- `previous_value`: a string with the earlier value.
- `current_value`: a string with the value after the change.

`service_account_id` and `workspace_id` tell you whose membership it was. Since `updates` is optional, handle records that arrive without it.